Podcast producers using a show-notes tool sometimes upload the wrong episode and want the agent to drop the job. The developer's first idea was to look for a dedicated halt method on the session.

In Claude Managed Agents, the way to stop a running session is an ordinary event. The client sends `user.interrupt` through the same `events.send()` call it uses for messages. In the TypeScript SDK:

```ts
await client.beta.sessions.events.send(session.id, {
  events: [{ type: 'user.interrupt' }],
})
```

The agent does not halt the instant this call returns. The session carries on until it reaches a safe boundary and only then goes idle, so the interface should show something like "Stopping…" until the idle arrives on the stream. One exception applies: a `user.interrupt` sent while the session is paused at its budget (its spend cap) is accepted and ignored, and it never appears on the stream.